**Four mistaken assumptions about Claude customer support chatbots, corrected**

*"A good retrieval system can answer anything."* Retrieval Augmented Generation (RAG) means fetching the information that is relevant to a query instead of sending everything in each prompt. It fits large amounts of static and dynamic context that would be expensive and slow to include every time. Embedding-based RAG is not sufficient, however, when a customer needs real-time information, such as an account balance or policy details. Those queries call for tool use, in which Claude signals the application to run a function with arguments that Claude specifies.

*"Claude resists misuse, so extra protection is wasted effort."* Anthropic's customer support agent guide, whose sample bot runs on `claude-opus-5-6`, does describe Claude as inherently resilient to misuse, out-of-scope queries and inappropriate responses. It still lists further steps for a deployed customer service bot. Harmlessness screens and input validation mitigate jailbreaks, which are attempts to exploit model vulnerabilities in order to generate inappropriate content.

*"Personal details may appear in a reply whenever they seem useful."* The recommended default runs the other way. Personally identifiable information (PII) is stripped from responses, and the exception applies only where the PII is explicitly required and also authorized. One of those conditions alone does not qualify.

*"The guide's chatbot works only in Python."* Only the user interface is tied to Python, and the reason is that it uses Streamlit, a Python framework. The `ChatBot` class, which encapsulates the interactions with the Anthropic SDK, is the piece that can be ported to any language.